Deciding whether people in a Claude Console organization can send thumbs up / thumbs down feedback to Anthropic is a task for an Admin of that Console account. If a member asks who can change whether their team is able to rate things with thumbs up or thumbs down, the answer is an account Admin, who manages that ability for the organization's members with an on/off feedback switch.